`limited` is the networking mode to choose for most cloud environments in Claude Managed Agents (beta). It restricts the sandbox where the agent runs to the hosts you name in `allowed_hosts`. The one exception to this recommendation is an agent that has to reach sites you cannot list in advance. For that case there is `unrestricted`, which permits all outbound traffic except what a general safety blocklist stops. Read about the risks of unrestricted networking before you select it.